**Q: I keep seeing two similar names in the Managed Agents beta, SessionEvent and SessionEventType. My guess is that one is the whole event and the other is just its label. Correct?**

Your guess is right. In the beta Claude Managed Agents API, `BetaManagedAgentsSessionEvent` is the union type for all event types in a session. Its members include `BetaManagedAgentsUserMessageEvent`, `BetaManagedAgentsUserInterruptEvent` and `BetaManagedAgentsUserToolConfirmationEvent`, among many others.

`BetaManagedAgentsSessionEventType` is narrower: it is the `type` of a session event, expressed as a string. Its values include `"user.message"`, `"user.interrupt"` and `"user.tool_confirmation"`, and many more exist beyond those three.